**I've got my Anthropic API key. That's all I need for the RAG cookbook, right?**

You need one more. The Claude Cookbook guide on Retrieval Augmented Generation (RAG), published July 2, 2024, requires two API keys: one from Anthropic and one from Voyage AI. The notebook relies on both services. It interacts with Claude through the `anthropic` Python library, and it generates its embeddings through the `voyageai` library, since the guide's basic RAG system is built on Voyage AI embeddings and an in-memory vector database. Get the Voyage AI key before you start working through the notebook.